A small business owner whose sending domain gets flagged can see email to real customers suffer for months. One cause is outreach sent at volume to guessed addresses, and it is hard to trace, since the owner is not going to link the trouble to a list of prospects received six weeks earlier. For these reasons, Anthropic's lead-finder skill, the prospect-list builder in its Small Business plugin, ranks a made-up email address presented as fact as the worst damage the skill can do.